**What prompt actually kicks off each run of the daily-brief agent, and where does the brief's title come from?**

Both come from the body of `agents/daily-brief/deployment.md`, the text under the YAML frontmatter. In the daily-brief quickstart from anthropics/claude-quickstarts, a Claude Managed Agents scheduled deployment, that body is sent as the first message of every run:

```text
Write today's brief.
The reader's time zone is America/New_York. Work out every date in that zone.
Follow your run steps in order. Today's edition is titled "Daily brief, <weekday> <month> <day>".
```

The message asks the agent to write the day's brief and to take its run steps in order. It also supplies the title template, "Daily brief, <weekday> <month> <day>", which has placeholders for the weekday, month and day.